For a summer festival, an event-ticketing company is adding a Claude chatbot, and the organizer wants to supply its own storage for safety data. The developer plans to plug that storage into the workspace shared by all organizers, then remove it when the season ends.

Both halves of the plan conflict with how Enterprise Frontier Safeguards (EFS) works on Claude Platform. With a customer-held bucket, the ticketing company links a workspace to that one customer alone, attaches the organizer's bucket and any key to it, and sends the organizer's traffic through that workspace. A shared workspace doesn't fit. The end-of-season cleanup isn't available either: after a workspace uses the bucket, the company can't delete its storage destination. The developer should tell the organizer beforehand to plan on keeping the bucket, any key, and Anthropic's access to both.